**Exercise with solution: which fingerprints go on the list?**

*Setting.* A Claude Enterprise MCP tunnel has several installs (copies of the tunnel stack), and one is about to be removed. The first removal step is to learn which installs share a certificate authority (CA), by printing and recording CA fingerprints.

| Install | Tool | State |
| --- | --- | --- |
| North | Docker Compose, first host | Running |
| South | Docker Compose, added host using North's certificate | Running |
| `tunnel-two` | Helm | Running, partway through a CA replacement |
| `mcp-tunnel` | Helm, same cluster as `tunnel-two` | Stopped |

*Question.* Where do you run the fingerprint command, and what do you record?

*Solution.* All four installs belong in the record. Being stopped or sharing a cluster or host with another install doesn't exempt one.

- **North:** run the command from its own deployment directory and record the result.
- **South:** an added host uses its first host's CA, so record each of North's fingerprints for South.
- **`tunnel-two`:** use this install's own name and cluster context. Removal commands on Helm assume `values.yaml` and the name `mcp-tunnel` unless a step says otherwise, so an install with another name substitutes that name in every step and command, including those on linked pages. Because a replacement is underway, record the old CA's fingerprint from your records together with any new fingerprint that the command prints.
- **`mcp-tunnel`:** the default name applies. Record its fingerprint.

*Extra credit.* Two more CAs can belong on the list although they are easy to miss: one that is still served after a return to the old CA, and one that is served by an install that prints nothing.